**Questions and answers on the limits of the Orla connector for Claude**

Orla is a bookkeeping service with a connector that opens its books to Claude. These answers follow Orla's own description of the connector.

**Can Claude send a payment through it?**
No. The connector cannot move money. Payments and transfers are not offered at its address at all, and neither are card details or fraud verdicts. Orla has tools for these, but they sit behind a separate door, with a human signature in front of them.

**Could the connector rewrite what a transaction was worth?**
It could not, and neither could anyone else. Three properties of a transaction in Orla are never editable: the amount, the date and the account. Orla reasons that an amount is what actually moved.

**Will Claude see full card numbers or IBANs?**
Not by default. Orla calls card numbers, IBANs and wallet addresses requisites, and masks them so that each comes back as a short tail like 4417. The masking applies in the field itself and also inside free text. Orla does this because everything an agent reads is passed to a model somebody else runs.

**Can the masking be lifted?**
The owner can turn full detail on for one grant. The screen where this is done tells the owner exactly what it means.

**Does connecting use up an agent seat?**
A connection takes no agent seat in the user's Orla plan.

**How is access ended?**
The connection can be revoked at any moment from the Agents screen in Orla.